A hostname that resolves beyond the RFC1918 private ranges gets blocked by the SSRF (server-side request forgery) check in an MCP tunnel proxy, under its default settings. On Claude Platform, where MCP tunnels are in research preview, first decide whether the address is legitimate. If it is, put the tightest covering CIDR in `upstream.allowed_ips`, keeping the private ranges other upstream MCP servers need, because the list overrides the default. The log entry for this case reads `IP validation failed: <ip> is not a private address`.